A program that calls both the Claude API and the Admin API with one organization-scoped Developer API key can't use identical headers for the two. Each call to the Claude API has to say which workspace it is for, while the Admin API refuses requests that carry that header. The header to add in the first case and strip in the second is `anthropic-workspace-id`.